**Using Claude from Georgia, Kazakhstan and neighboring countries**

For a person living in Georgia, Armenia or Azerbaijan, Anthropic's assistant is within reach. Farther east, residents of Uzbekistan, Kazakhstan, Turkmenistan, Tajikistan and Kyrgyzstan can use it too. The three Caucasus countries and the five Central Asian ones are named in the Claude Help Center article "Where can I access Claude?" as places where Claude is available.